**Briefing: the Delinea Secret Server plugin for Claude**

Delinea Secret Server is the name of a plugin in the Claude marketplace, listed at claude.com/marketplace/plugins/delinea-secret-server. The plugin shares its name with one of the two Delinea products it connects to. Its listing names both Delinea Secret Server and the Delinea Platform as systems that a user can work with from Claude.

The listing describes the plugin in a single sentence: "Work with Delinea Secret Server and the Delinea Platform from Claude: find and use secrets without exposing passwords, run SQL reports, and manage folders, users, groups, roles and access requests."

That sentence makes three claims about what the plugin does.

The first concerns secrets. A user can locate a secret and then put it to use, and the listing says this happens without passwords being exposed.

The second concerns reporting. The plugin can run SQL reports, meaning reports based on SQL, the query language for databases.

The third concerns administration. The listing names five kinds of object that the plugin can manage:

1. folders
2. users
3. groups
4. roles
5. access requests

The plugin's advertised scope therefore has a usage side and an administrative side. Finding and using secrets belongs to the first, while SQL reports and the management of folders, users, groups, roles and access requests belong to the second. All of these capabilities, including the statement about passwords, are claims made by the plugin's marketplace listing.